The `/install` route of the Zoom plugin's Hello World Zoom App starts the OAuth flow. It creates a code verifier from 32 random bytes in hex, derives a code challenge as the base64url-encoded SHA-256 hash of that verifier, and makes a random state value from 16 bytes in hex. The verifier and state go into the session.

```javascript
const verifier = crypto.randomBytes(32).toString('hex');
const challenge = crypto.createHash('sha256').update(verifier).digest('base64url');
const state = crypto.randomBytes(16).toString('hex');

req.session.codeVerifier = verifier;
req.session.state = state;
```

The route then redirects to `https://zoom.us/oauth/authorize` with `client_id`, `response_type=code`, `redirect_uri`, `code_challenge`, `code_challenge_method=S256` and `state`.